**Message threads: a fallback model can be skipped**

A message thread adds an exception to server-side fallback, the beta in which the Claude API retries a refused request on another model and returns one response. On a thread, the API might skip a fallback model. Code that uses threads therefore can't assume that each model in `fallbacks` gets an attempt. The top-level `model` field of the response names the model that produced the returned message.